Genomics, immunology and cancer are the three areas of deep expertise that Anthropic attributes to one of the Claude customers it has profiled, an organisation it counts among Australia's leading biomedical research institutes. That organisation is the Garvan Institute of Medical Research, and the description appears in Anthropic's customer Q&A titled "How the Garvan Institute is changing the way it does science with Claude."